The value-creation-plan skill in Anthropic's anthropics/financial-services repository specifies two deliverables in its final step. The first is a Word document or PowerPoint holding a one-page executive summary, an EBITDA bridge chart, value creation lever detail at one page per lever, a 100-day plan timeline, a KPI dashboard and an accountability matrix showing who owns what. The second is an Excel model backing the EBITDA bridge, the walk from current to target EBITDA.